**Moving Zoom meeting audio to a transcription service**

Sending meeting audio onward for transcription takes a subscription and a callback in the Zoom Meeting SDK for Linux. The pattern in the partner-built Zoom plugin's Meeting SDK Linux guide subscribes through `GetAudioRawdataHelper()`. PCM audio then arrives as an `AudioRawData` pointer, whose buffer and length come from `GetBuffer()` and `GetBufferLen()` and are sent to the service. The callback doing this work is an override of `onMixedAudioRawDataReceived` in a subclass of `IZoomSDKAudioRawDataDelegate`.

```cpp
auto* audio_helper = GetAudioRawdataHelper();
audio_helper->subscribe(new TranscriptionAudioDelegate());

class TranscriptionAudioDelegate : public IZoomSDKAudioRawDataDelegate {
    void onMixedAudioRawDataReceived(AudioRawData* data) override {
        sendToTranscriptionAPI(data->GetBuffer(), data->GetBufferLen());
    }
};
```